**New to AWS here. When people say SigV4 requests to Claude Platform on AWS use "the credential chain", where can those credentials come from?**

Signature Version 4 (SigV4) signing needs AWS credentials, configured by a method that your SDK supports. The AWS default credential provider chain includes these places:

- Environment variables: `AWS_ACCESS_KEY_ID`, `AWS_SECRET_ACCESS_KEY` and `AWS_SESSION_TOKEN`
- The shared credentials file, `~/.aws/credentials`
- The shared config file, `~/.aws/config`, including SSO and `credential_process`
- Web identity through `AWS_WEB_IDENTITY_TOKEN_FILE` and `AWS_ROLE_ARN`, for IRSA and GitHub Actions
- ECS container credentials
- The EC2 instance metadata service (IMDS)

After you configure one of them for Claude Platform on AWS, run `aws sts get-caller-identity` to verify that the credentials work.